Projects in Claude.ai suit content repurposing that happens on an ongoing basis. A user can create a project named, for example, "Content Production" and place brand guidelines, past examples and platform best practices in its Project Knowledge, the project's reference material. Project instructions then tell Claude how to maintain brand voice, with guidance such as "casual but expert, specific not generic." Set up this way, each repurposing task goes faster and comes out more on-brand.